**Building the secrets inventory for a Claude Managed Agents self-hosted sandbox. How many credentials should be on the list?**

Three, and one of them is conditional. A self-hosted environment (`config.type: "self_hosted"`) runs tool execution on your infrastructure through a worker that polls Anthropic's work queue.

- `ANTHROPIC_ENVIRONMENT_KEY` gives access to one environment's work queue. You generate it in the Console.
- `ANTHROPIC_WEBHOOK_SIGNING_KEY` verifies webhook signatures. You need it only if webhooks wake your worker.
- The work-item `secret` (`ANTHROPIC_WORK_SECRET`) is per-session, and Anthropic issues it on the claimed work item.

Worker authentication differs on two platforms. Console-generated environment keys don't work on Claude Platform on AWS or on Claude Models on Google Cloud (Anthropic managed), where the worker uses that platform's own credentials.